**Q: Going by the name, I assume Anthropic's skill-creator plugin is only useful when I'm starting a brand-new skill. I already have one written, so it's not for me, right?**

That assumption is mistaken. The README of skill-creator, a plugin in the anthropics/claude-plugins-official repository on GitHub, lists four situations in which to use it, and starting fresh is just one of them. It says to use the plugin when users want to:

- create a skill from scratch
- update or optimize an existing skill
- run evals (evaluations) to test a skill
- benchmark skill performance with variance analysis

Someone who already has a skill written can turn to the last three. You can revise or optimize the skill, test it by running evals, and benchmark its performance, with variance analysis as part of that benchmark.